**Comparison: strength, exposure and concession in /demand-intake**

After its eight core questions, the `/demand-intake` skill in the litigation-legal plugin of Anthropic's claude-for-legal repository can ask a strategic block of six more: 9 on leverage and BATNA, 10 on downside tolerance, 11 on tone posture, 12 on settlement-communication posture, 13 on privilege filters, and 14 on admission and accord-and-satisfaction risk. Questions 9, 10 and 14 examine the same planned demand letter from different positions.

| Question | Angle | What is asked |
|---|---|---|
| 9. Leverage and BATNA | The sender's strength | Sources of negotiating power, the response to a refusal, the recipient's best alternative |
| 10. Downside tolerance | The sender's exposure | Reputation, precedent, disclosure, insurance |
| 14. Admission and accord-and-satisfaction risk | What the letter may concede | Admissions, and claims settled by accident |

Question 9 sorts power into contractual rights and factual, reputational or commercial leverage. It asks whether a refused sender would litigate, go public or take a smaller outcome. BATNA means a party's best alternative to a negotiated agreement, and the recipient's matters because, as the skill puts it, "If they don't think we'll sue, the demand is weak."

Question 10 turns to costs: reputational exposure if the dispute becomes public, a precedent that affects other matters, regulatory or disclosure implications such as the dispute becoming a 10-Q item, and whether coverage is waived by sending without first tendering to the insurer.

Question 14 looks for anything the counterparty could later characterize as admitting fact or liability, and for the risk of inadvertently satisfying or purporting to accept a separate claim. The example given is a check marked "payment in full," which can end a disputed debt once cashed.